Characters are not what Claude processes directly. Text supplied to the model is first converted from a sequence of characters into a sequence of the model's own smallest units. Ordinary text-level interaction typically keeps those units hidden, but anyone inspecting precisely what goes into and comes out of a language model needs to take them into account. The units produced by this encoding are tokens.